**Starting fresh in the Agent SDK Workshop**

An agent in the Agent SDK Workshop, which teaches the Python Claude Agent SDK, can be configured to remember across restarts. A participant who wants a fresh start needs the workshop's memory files cleared. One subcommand of the workshop's entry point wipes all of those files, and it is named `reset`:

```bash
./workshop reset
# Windows: python workshop reset
```